# Permission modes in Claude Code

Claude Code works by taking actions such as reading files, editing them and running commands. A permission mode settles in advance which of those actions may happen without a question. Instead of approving each action one prompt at a time, you decide once, choosing the mode that suits the job and the amount of trust you are comfortable extending.

There are six modes: Manual, Accept edits, Plan, Auto, Don't ask and Bypass permissions. They differ in where they place the boundary between what runs freely and what waits for your sign-off.

Three of them cover everyday, hands-on work.

**Manual** lets reads go ahead with no prompt. Every other action stops and asks you first.

**Accept edits** widens the boundary. Reads, file edits and common file system bash commands all run without asking. It is meant for iterating on code that you review after the fact.

**Plan** is for research. Claude investigates and proposes changes but edits nothing. Reads run freely. When auto mode is available, the commands Claude runs to explore are reviewed by auto mode's classifier, a separate model that checks actions before they execute, and the commands it approves run without a prompt.

No separate command has to be memorized for these modes. Pressing shift-tab cycles through manual, accept edits, plan and auto, and the status bar at the bottom of Claude Code always shows the active mode, so a glance tells you what Claude is currently allowed to do.